Code written by Claude can deal with a failed tool once it is told about the failure. In the Claude API's programmatic tool calling, which needs the code execution tool at `code_execution_20260120` or later, the paused code gets whatever string the application returns, including a message like `"Error: Query timeout - table lock exceeded 30 seconds"`. The application delivers it as the `content` of a `tool_result` whose `tool_use_id` matches the call that failed.